An application can offer Claude a code execution tool, describe which functions exist, and run whatever code Claude sends locally, in the place where those functions are defined. Little of the application has to be re-architected, and the developer fully controls both environment and instructions. The cost is security: no sandbox contains the untrusted code, and code injection can arrive through tool calls. This self-hosted form of the programmatic tool calling pattern is named client-side direct execution.